**Q: How do I fetch a single allow or block rule from a Claude Tag Bundle?**

Call Get Bundle Domain in Anthropic's beta Organization API. A Bundle Domain is an entry that allows or blocks requests in the sessions that can use a Claude Tag Bundle, and this endpoint returns exactly one of them. The path takes two identifiers, the Bundle's and the Bundle Domain's:

```http
GET /v1/organizations/claude_tag/bundles/{bundle_id}/domains/{domain_id}
```

To see every host that the Bundle allows or blocks, call List Bundle Domains instead, at `GET /v1/organizations/claude_tag/bundles/{bundle_id}/domains`. Get Bundle, which returns the Bundle itself, does not return what the Bundle grants, so its domains come from these domain endpoints.